Sessions in Claude Managed Agents (beta), which are agent instances within an environment, support twenty models. Grouped by family, they are:

- Fable: `claude-fable-5-2`, `claude-fable-5-1`, `claude-fable-5`
- Mythos: `claude-mythos-5-2`, `claude-mythos-5-1`, `claude-mythos-5`, `claude-mythos-preview`
- Opus: `claude-opus-5-6`, `claude-opus-5-5`, `claude-opus-5`, `claude-opus-4-8`, `claude-opus-4-7`, `claude-opus-4-6`, `claude-opus-4-5-20251101`
- Sonnet: `claude-sonnet-5-6`, `claude-sonnet-5-5`, `claude-sonnet-5`, `claude-sonnet-4-6`
- Haiku: `claude-haiku-5-5`, `claude-haiku-4-5-20251001`

The list covers three Fable, four Mythos, seven Opus, four Sonnet and two Haiku model IDs.